**Q: Just checking my understanding. With QuickDesign, `@Image2` in a prompt simply means the second `--reference-image` I typed, right?**

Yes. The QuickDesign skill explains that nano-banana-2 (for image edits) and Seedance 2.0 R2V (for reference-to-video generation) reason over reference images in submission order. The first `--reference-image` becomes `@Image1`, the second becomes `@Image2`, the third becomes `@Image3`, and so on. If you list an avatar photo first and a side shot of a sneaker second, the avatar is `@Image1` and the sneaker is `@Image2`. The prompt should then point to each photo by its label rather than by describing it, as in "@Image1 holds a sneaker matching @Image2 exactly".